In C# and Go the field is spelled `Programs.Efs`; elsewhere it is `programs.efs`. Under either spelling it sits on a customer's user profile, and it is what a platform offering Enterprise Frontier Safeguards (EFS) reads to track that customer's approval. The platform retrieves every customer's user profile on a schedule and inspects the field each time. Status change events can prompt an earlier look, but they don't report every change, so the scheduled retrieval has to stay in place.